Runway Agent, the Claude-powered agent at the center of the Runway Creative platform, supports editing by asking. A user tells the agent what should change, and the agent revises the piece. Runway's Claude Marketplace listing gives three examples of such requests: a punchier opening, a different voiceover and a new look.